Imagine a multiple-choice eval for a Claude API application in which the position of an option, or a keyword in the question, gives away the right answer. A program that does no real work could then earn a good score. The warning sign is a do-nothing or majority-class baseline that beats chance by a wide margin, which shows that part of the score comes from the pattern and not from the task. Such patterns are called annotation artifacts.